# Worked example: specifying SSO login with write-spec

This example follows one single sign-on (SSO) requirement through the write-spec skill in Anthropic's product-management plugin, which directs Claude in drafting product requirements documents (PRDs).

**The story.** The skill names five common mistakes in user stories: vagueness ("I want the product to be faster"), prescribing a UI widget in place of the need ("I want a dropdown menu"), giving no benefit ("I want to click a button"), excessive size ("I want to manage my team") and internal focus, such as refactoring the database, which is a task and not a story. A story that avoids them reads: "As a team member, I want to be automatically redirected to my company's SSO login so that I do not need to remember a separate password."

**The priority.** To decide whether the redirect is a Must-Have (P0), meaning the feature cannot ship without it, Claude applies the skill's question: "If we cut this, does the feature still solve the core problem?" A no makes it P0.

**The write-up.** Every requirement gets a clear, unambiguous description of expected behavior, acceptance criteria, any technical considerations or constraints, and flagged dependencies on other teams or systems.

**The acceptance criteria.** In Given/When/Then format, which pairs a precondition and a user action with an expected outcome:

- Given the admin has configured SSO for their organization
- When a team member visits the login page
- Then they are automatically redirected to the organization's SSO provider

The skill also allows a checklist:

- [ ] SSO login creates a new account if one does not exist
- [ ] SSO login links to existing account if email matches
- [ ] Failed SSO attempts show a clear error message